**Pair diff, probe, eval: three measurement stages**

Pair diff, probe and eval are the stages for measuring a fix in a Claude API preserved-thinking migration, on models such as Claude Opus 5.5.

1. The pair diff runs `prefix_diff.py` on the requests where a conversation first broke.
2. The probe re-run waits until that pair is clean. It replays the same slice of test conversations and compares two figures with the previous kept state: the share of conversations with a break, and the first-break turn.
3. The quality eval is repeated only when one exists and the change is of a behavior-affecting kind.